An API call from a Zoom App that fails without reporting an error is a symptom with a listed remedy. The developer should go to the Zoom Marketplace and add whichever scopes the call requires. This advice appears in the quick reference of the `zoom-apps-sdk` skill, part of the partner-built Zoom plugin in anthropics/knowledge-work-plugins, which files the silent failure under OAuth scopes.